**How do I pull the list of people asking for a higher spend limit? Also, will requests from former employees show up?**

Call `GET /v1/organizations/spend_limit_increase_requests` in the Claude Enterprise Admin API with a key that has the `read:spend_limits` scope. It lists spend limit increase requests, which members submit to ask for a higher cap on usage credit spending, with the newest first (`created_at` descending). The response holds a `data` array of requests and a `next_page` cursor, which is null once there are no more pages. Former employees won't appear: requests from anyone who is no longer a member of the organization are excluded. The API is in public beta for Enterprise organizations with usage credits enabled.